A Claude Enterprise chat can go from `{"cost_code": "CC-4410"}` to `{}` and back again with no tag activity logged in the Activity Feed. That sequence occurs when the chat is moved into a project and later moved out. While inside, the Compliance API returns the empty object, because a project's tags are never placed in a chat's `tags` field. Project moves in either direction do not record `claude_chat_tags_updated`.